**Beta token** is one of three signs that an MCP tunnel in claude.ai is a research preview tunnel. The other two are a **Beta** badge on the tunnel's page and the absence of a **Connect tokens** section there. Any one of them is enough. For such a tunnel, the Claude Enterprise troubleshooting instructions hold only when the install runs release 3.0.0 or later. An install on an earlier release has two routes: upgrade from research preview, or contact your Anthropic account team.